Priya is writing a script that copies her company's Claude configuration into a spreadsheet every week, and her parser crashed the first time a value came back empty. She is calling the Claude Compliance API endpoint `GET /v1/compliance/organizations/{organization_id}/settings`, which returns the settings currently in force for an organization.

Each entry in the `settings` array is a typed object, so her code should branch on the kind of entry. Boolean settings carry a `name` and a boolean `value`. Integer settings carry `type: "integer"` and a number or null, where null means no limit or value is in force. String settings carry `type: "string"`, where null means no value is configured.

```json
{"type": "integer", "name": "claude_in_slack_session_retention_days", "value": null}
```

The `type` field is optional in the schema, so her parser should also cope when it is absent.